**How to turn the initiating-coverage template into a finished report**

Anthropic's financial-services repository on GitHub (anthropics/financial-services) contains an equity-research plugin whose initiating-coverage skill comes with a report template, report-template.md. The template is an outline for an equity research initiation report. These steps follow its instructions.

1. **Produce the charts.** The target is 20-30+ charts across the report, generated as image files with Python (matplotlib or plotly) before the Word document is created. Give particular attention to revenue by product or segment, revenue by geography, and financial performance trends, which the template singles out.

2. **Write the analysis.** Present positive and negative aspects objectively, and use specific data and examples in place of generic statements. Every data point needs a citation and source.

3. **Write page 1 last.** The usage notes call page 1 the most important page, and they say to draft this executive summary only after the full analysis is complete. It must hold all key information: fast facts, a financial snapshot, three charts, a valuation summary, the thesis and the risks.

4. **Build the Word document.** Convert the outline using the DOC (DOCX) skill, with proper formatting, styles, headers and footers, and page numbers. Headers, body text, tables and charts should each keep a consistent style throughout. Embed the charts within the text instead of grouping them separately.

5. **Proofread.** Check the whole report for accuracy, paying special attention to financial data and calculations.

According to the repository's README, such output is draft analyst work product staged for review and sign-off by a qualified professional.